A game developer installed the Discord plugin for Claude Code so he could message his session from the couch. He needs Claude Code to recognize his account as an approved sender.

The Discord and Telegram plugins are Claude Code channels, which are MCP servers that push chat messages into a running session (a research preview feature). Both keep a sender allowlist, and both fill it by pairing. He finds his bot in Discord and sends it any message. The bot answers with a pairing code. Back in his Claude Code session, he runs the command with that code:

```
/discord:access pair <code>
```

His sender ID is then added to the allowlist. Someone using Telegram follows the same steps with a different command:

```
/telegram:access pair <code>
```